Setting `"type": "agent_with_overrides"` in the `agent` argument lets one Claude Managed Agents session depart from its stored agent. This Python call makes two changes: `model` receives a new value, and `system` receives `None`, which clears the system prompt.

```python
session = client.beta.sessions.create(
    agent={
        "type": "agent_with_overrides",
        "id": agent.id,
        "model": "claude-opus-5-6",
        "system": None,
    },
    environment_id=environment_id,
)
```

Both changes hold for this session only. Fields that aren't listed are inherited from the agent's latest version, since `version` is omitted.